**The `computer-use-2025-11-24` header and when to stop sending it**

`computer-use-2025-11-24` is the beta header value that the `computer_20251124` version of Claude's computer use tool requires, and `computer-use-2025-01-24` does the same job for `computer_20250124`. Neither belongs in a request that uses `computer_toolset_20260801`, so a migration deletes whichever line was present:

```
anthropic-beta: computer-use-2025-11-24
anthropic-beta: computer-use-2025-01-24
```

SDK users remove the equivalent setting, which is `betas`, spelled `Betas` in C# and Go, `.addBeta()` in Java and `.add_beta()` in Rust. The Messages API call also moves out of the beta namespace and onto the standard client.